A C# developer calling Claude Managed Agents has no beta header to write by hand. Managed Agents requests need one, and the Anthropic C# SDK supplies it from inside the methods themselves. To get that behavior, look for the calls in the SDK's beta area: creating an agent, an environment or a session goes through `client.Beta.Agents`, `client.Beta.Environments` or `client.Beta.Sessions`, all members of `client.Beta`.